A garden-center owner's nephew is wiring Claude to the shop's inventory function. His first draft calls the function "check plant stock!" and lists its arguments in a sentence.

A custom tool definition (`BetaTool`) in the Claude beta Messages API requires two things. The `name` is 1 to 128 characters matching `^[a-zA-Z0-9_-]{1,128}$`, so spaces and exclamation marks are out; the model calls the tool by this name in `tool_use` blocks. The `input_schema` is a JSON schema with `type: "object"` and optional `properties` and `required`, and it defines the shape of the input that the model will produce.

```json
{
  "type": "custom",
  "name": "check_plant_stock",
  "input_schema": {
    "type": "object",
    "properties": {"species": {"type": "string"}},
    "required": ["species"]
  }
}
```

The `type` of `"custom"` is optional. The definition also optionally accepts `input_examples` and `cache_control`.